Connection drops are common in the van where a land-surveying firm's developer tests releases of a boundary-report plugin. His habit is to press up-arrow and rerun any upload that did not finish cleanly.

With the Plugins API on Claude Platform, that habit has a lasting cost. No endpoint accepts an `Idempotency-Key`, so the server cannot be told that a second request repeats the first. Rerunning a failed Create a plugin or Create a version request can store the same files twice, and a single version cannot be deleted afterward.

Before any resend, he should read the HTTP status of the failed upload, which is the first clue to whether the files were kept. A `400` on a single request means that nothing was stored, for instance, while a missing response means that the upload might have been stored and needs a check.